**Adding, changing or removing a federation rule's workspace**

Enabling an Anthropic federation rule in further workspaces is the job of the `anthropic_federation_rule_workspace` resource, since editing the workspace on the rule itself disables it in the previous workspace. Deleting that line from the configuration has no effect on where the rule is enabled. A rule must name a workspace except when `applies_to_all_workspaces` is set to `true`. The argument that names it is `workspace_id` on `anthropic_federation_rule`, part of the Anthropic Terraform provider (public beta).

```terraform
workspace_id = "wrkspc_01AbCdEfGhJkLmNpQrStUvWx"
```